**The Approve button on our Claude apps gateway sign-in page works in Safari and Firefox, but Chrome refuses with a Content Security Policy `form-action` error. Why only Chrome?**

Chrome applies the `form-action` directive to every hop of the redirect chain that follows the form submission. The error, "Refused to send form data … violates … Content Security Policy directive: form-action", means your identity provider (IdP) sends the browser onward to a second host that isn't on the allowlist.

Load the Approve page in Chrome and open DevTools → Console, which names the origin that was blocked. Add it to `oidc.form_action_origins` in `gateway.yaml`. If the IdP redirects through several additional origins, each one needs its own entry in that setting.